**`tool_addition` and `tool_removal` blocks in TypeScript system messages**

`tool_addition` and `tool_removal` are block types allowed in the `content` of a `beta` system message in the Anthropic TypeScript SDK v1, alongside a string or text blocks. Outside `beta`, system content is limited to a string or text blocks, and an image block compiles in neither. The `beta` system type is also the only one with `clear_at` and `output_config`. Its `content` is optional, so the `content` of a `BetaMessageParam` can be `undefined`.